A security engineer has a habit of asking, before she runs public example code, whether a machine could have posted it with no person involved. She puts that question to Anthropic's collection of Claude Code setups, skills and demos.

According to the README of the GitHub repository anthropics/claude-code-playground, no CI job, bot, webhook or scheduled task ever publishes entries to the public repository. Entries are exported by hand by a maintainer. The README states the role of CI in one line: "CI only checks; it never publishes."

Two pieces of automation do exist in the public repository, and the README names them as the only ones. The first is Dependabot, which keeps the pinned GitHub Actions current. The second is the CLA check. Neither of them publishes entries.